**Q: I'm new to this. On my Mac I want Claude to start a dev server and hit it on localhost while the Python Agent SDK sandbox is on. What do I turn on?**

Set `allowLocalBinding` to `True`. The option belongs to `SandboxNetworkConfig`, the dictionary under the `network` key of your sandbox settings. It is a `bool` that defaults to `False`. On macOS, enabling it allows sandboxed processes such as dev servers to listen on ports and to connect to localhost.

```python
from claude_agent_sdk import ClaudeAgentOptions

options = ClaudeAgentOptions(
    sandbox={
        "enabled": True,
        "network": {"allowLocalBinding": True},
    }
)
```

Like the other network settings, it applies to sandboxed Bash commands when `enabled` is `True`.